**Q: I'm new to Claude Desktop 3P. Once employees log in to Claude with their work account, are they also logged in to our model provider, or do I hand out one key to everybody?**

The two sign-ins are separate. With the Enterprise Admin Console, users sign in to Claude Desktop with their work account, and they authenticate independently to your inference provider, the service that receives every model request. You choose the method in the **Credential kind** field on the **Connection** page, under **Organization settings > Desktop 3P**.

Pick an interactive sign-in wherever your provider offers one. You then have no shared credential to distribute or rotate. The console has no field for API keys, bearer tokens, or passwords.